# Claude Managed Agents concepts, as taught by "Ship Your First Managed Agent"

Anthropic's "Ship Your First Managed Agent" workshop, a sample in the anthropics/cwc-workshops repository, builds an incident-response agent team and uses it to introduce the parts of Claude Managed Agents. It names four core resources: agents, environments, sessions and events. Five further features are built on top of them.

A **skill** is a folder of instructions that the agent loads on demand. Skills are published as versions.

**Custom tools** work in the opposite direction from what a cloud agent might suggest. The agent runs in the cloud, but it calls functions on the user's laptop, and those calls travel over the event stream.

**Multiagent** means a coordinator with a roster of agents, each of which runs as a thread. In the workshop the coordinator is an incident commander, and each investigator on the incident runs in its own thread.

**Memory stores** are persistent folders mounted into the session. A store is either read-only or read-write. The workshop uses one of each: read-only team history and a read-write notebook for the agent.

The last feature is the **sandbox and session outputs**. The agent writes and runs code in its container, and the files it produces are downloaded through the Files API. The location matters: whatever the agent writes under `/mnt/session/outputs/` is what comes back, and the workshop's dashboard uses this to offer a postmortem PDF for download.